Claude Opus 5.6 and 5.5, Sonnet 5.6 and 5.5, Fable 5.2, 5.1 and 5, and Mythos 5.2 and 5.1 can all show progress updates, their brief notes between tool calls, on Amazon Bedrock (bedrock-runtime). The feature is in beta there, and the platform expects the beta name inside the body of the request. Besides setting `thinking.display` to `"updates"`, add this entry to the JSON body:

```json
"anthropic_beta": ["thinking-display-updates-2026-08-18"]
```

The field that opts the request in is the `anthropic_beta` array.